Inference hooks, the Claude Enterprise feature that asks an organization's AI security server for allow or deny verdicts, define three hook events: `prompt`, `tool_call` and `file`. The `prompt` event fires a single time for each governed inference request, and it does so before inference starts. It depends on the **Check prompts and tool calls** setting, which is on by default. File checks, which the `file` event serves, are in beta.